A marine biologist keeps a growing collection of Python scripts for cleaning sensor data, and she works on them in Claude Code. Too often she discovers that a function received the wrong kind of value only after a long run fails partway through. She wants such mismatches examined before anything executes.

The pyright-lsp plugin fits this need. It is a Python language server, namely Pyright, for Claude Code, and it provides static type checking and code intelligence. A language server is a program that analyzes code in one language on behalf of another tool. Static type checking examines the types in code without running it, which is the early check she is looking for.

She can find pyright-lsp in the `plugins` folder of the GitHub repository `anthropics/claude-plugins-official`. That folder holds internal plugins developed and maintained by Anthropic.